At noon, a furniture store deploys a friendlier brand voice to its shopping chatbot on Claude Sonnet 5.6. New chats work. Chats opened that morning start failing with a 400 as soon as shoppers send another message.

The deploy replaced the system prompt under conversations that already held thinking blocks. Claude's preserved-thinking check, also called the history-editing check, binds each thinking block to the conversation that produced it. A later change to the system prompt, the tool list or any earlier message can make a request that sends the block back fail with ``Invalid `signature` in `thinking` block. The block is bound to a different conversation.`` Claude Sonnet 5.6 applies this check on every account.

The lasting fix is a harness that stops editing history, so open chats keep their original prompt. Stuck chats recover by stripping thinking blocks, or by resending with `thinking.block_binding.prefix_mismatch_behavior: "drop_block"` under beta `thinking-binding-controls-2026-08-01`.